**A leftover token in the vault**

A secret can remain in storage after its credential is archived, so deletion is the right way to retire one. Consider a tickets MCP server that agents used to reach with a token you supplied. Wait until nothing depends on that token, revoke it with its issuer, and delete the credential that held it. This cleanup applies after moving the MCP server to a `wag` credential, the type used by workload authorization grants (beta) in self-hosted Claude Managed Agents.